**Q: Fields for the renewal record from a SaaS review in claude-for-legal?**

The saas-msa-review skill, part of the commercial-legal plugin in Anthropic's claude-for-legal repository, reviews SaaS subscription agreements and passes renewal details to the renewal-tracker skill. According to saas-msa-review, the renewal-tracker register expects twelve fields:

```yaml
counterparty:         [name]
agreement:            [title]
signed_date:          [ISO date]
initial_term_end:     [ISO date]
renewal_mechanism:    [e.g., "auto-renew annual"]
notice_period_days:   [integer]
cancel_by_effective:            [ISO date — initial_term_end minus notice_period_days]
price_on_renewal:     [mechanism as written]
annual_value:         [integer, if stated]
business_owner:       [email, if known]
clm_id:               [id if available]
status:               active
```

Only `status` comes with a fixed value, `active`. The `renewal_mechanism` field takes a description such as "auto-renew annual".